A firmware developer named Hana has a tricky concurrency change to ship. She is tired of review feedback about naming and formatting, she worries about bugs that a quick pass overlooks, and she needs her terminal for a long test run.

Claude Code's ultrareview, a research preview started with `/code-review ultra`, differs from the local `/code-review` on all three points:

- **Signal**: each finding it reports has been independently reproduced and verified, so the results concentrate on real bugs rather than style suggestions.
- **Coverage**: a larger fleet of reviewer agents explores the change in parallel, which brings up issues that a local review can miss.
- **Resources**: the whole review happens in a cloud sandbox and uses no local resources, so Hana's terminal stays free for other work while it runs.

She needs to be signed in with a claude.ai account to use it.